**The plan approval prompt in Claude Code**

Plan mode is the Claude Code permission mode in which Claude researches and proposes changes before starting the work. Its approval prompt appears once the plan is ready and offers three choices. **Yes, and use auto mode** approves the plan and starts in auto mode, where a classifier model reviews actions instead of you. **Yes, manually approve edits** approves the plan and has you review each edit individually. **No, keep planning** stays in plan mode so you can tell Claude what to change. The first option's wording differs when auto mode is unavailable or bypass permissions are enabled.